# Zoom's Classic OAuth Scopes in the Zoom Plugin

Anthropic's knowledge-work-plugins repository on GitHub contains a partner-built Zoom plugin at `partner-built/zoom-plugin`, a Claude plugin for planning, building and debugging Zoom integrations. Among its files is `skills/oauth/references/classic-scopes.md`, a catalog of Zoom's classic OAuth scopes. A scope is a named permission that an app requests. The catalog groups scopes by category and gives each one a short description followed by its associated APIs. It cites https://developers.zoom.us/docs/integrations/oauth-scopes/ as the origin of the list.

The opening categories differ in size. Account has three scopes: `account:master`, described as "View and manage sub accounts"; `account:read:admin`, described as "View account info"; and `account:write:admin`, described as "View and manage account info".

Billing has a single scope, `billing:master`, described as "View and manage sub account's billing info". Its plan APIs subscribe an account to a plan, subscribe a subaccount to an additional plan, update or cancel a base plan, update or cancel additional plans, and get account plan information and plan usage.

Calendar has four scopes arranged in two pairs. Both `calendar:read` and `calendar:read:admin` carry the description "View calendar", while `calendar:write` and `calendar:write:admin` share the description "Manage calendar". Within each pair, the `:admin` scope lists the same set of associated APIs as the scope without that suffix, so neither the description nor the set of APIs tells the two members of a pair apart.